**Q: Does the `run_velocity_analysis` helper for veloVI overwrite the AnnData I pass in? I assumed it modifies it in place and returns nothing.**

It does neither. The function, defined in the veloVI reference of the scvi-tools skill in Anthropic's bio-research plugin, is a complete RNA velocity pipeline. It runs `adata = adata.copy()` before any preprocessing, so it works on a copy, and it ends with `return adata, model`, giving back both the AnnData with velocity and the trained model. Its signature is:

```python
def run_velocity_analysis(
    adata,
    spliced_layer="spliced",
    unspliced_layer="unspliced",
    n_top_genes=2000,
    max_epochs=500
):
```

The two layer arguments name the spliced and unspliced counts, `n_top_genes` is the number of velocity genes, and `max_epochs` sets the training epochs. Capture both outputs when calling it:

```python
adata_velocity, model = run_velocity_analysis(adata)
```